# Recipe: a quick cost readout for one Claude fast mode call

**Goal.** While developing against the Claude API, print the speed and a rough price for a single fast mode request to Claude Opus 5.5, using the Python SDK.

```python
import anthropic

client = anthropic.Anthropic()

response = client.messages.create(
    model="claude-opus-5-5",
    max_tokens=1024,
    speed="fast",
    messages=[{"role": "user", "content": "Hello"}],
)

print(response.usage.speed)

if response.usage.speed == "fast":
    usd = (response.usage.input_tokens * 8 + response.usage.output_tokens * 40) / 1_000_000
    print(usd)
```

**Speed first.** `response.usage.speed` is either `"fast"` or `"standard"` and tells how the request was really served, so the fast rates are applied only when it says `"fast"`.

**Choosing the constants.** The 8 and 40 are USD per million tokens (MTok) of input and output, the fast mode price for Claude Opus 5.5 and also for Claude Opus 5.6. Claude Opus 5, whose fast mode is in research preview, costs $10 and $50. Claude Fable 5.2 and Claude Mythos 5.2 cost $16 and $80.

**Prompt length.** The fast mode multiplier on standard rates covers the full context window, so requests over 200k input tokens are included.

**What the estimate omits.** Prompt caching multipliers and the data residency multiplier stack on these prices. On Claude Models on Google Cloud (Google managed), fast mode prices come from Google Cloud, so these constants don't apply.

**When to use something else.** The `usage.speed` field covers one response. For fast mode usage and costs across a whole organization, use the Usage and Cost Analytics API.